Before approving any new automation, Hannah, an engineering manager at a game studio, asks what it can reach. A developer has proposed adding an AI assistant to their GitHub repository, and she wants to know which tools it has and whether the list can grow later.

The proposal is Claude Code Action, and its README lists a feature called Flexible Tool Access. The action gives Claude access to GitHub APIs and to file operations. Additional tools can be enabled via configuration. Hannah therefore has a two-part answer for her review: GitHub APIs and file operations are the stated access, and further tools are something the team turns on through configuration. The repository's Configuration document covers MCP servers, permissions, environment variables and advanced settings.